The internal-comms skill is the example that Anthropic shows on its Agent Skills page, where a skill is a folder of instructions for Claude. It is for writing internal communications in the formats that a company likes to use. Its SKILL.md file lists seven kinds:

```markdown
## When to use this skill
To write internal communications, use this skill for:
- 3P updates (Progress, Plans, Problems)
- Company newsletters
- FAQ responses
- Status reports
- Leadership updates
- Project updates
- Incident reports
```

A 3P update, as the list spells out, covers Progress, Plans and Problems.